How widely should a set of instructions for Claude be available? In Claude Code, the answer to that question tells you where to put the skill. If you want it yourself across all your projects, the home directory is the right place. If every contributor to one codebase should have it, commit it to that repository. If an entire team needs it, ship it in a plugin or deploy it with managed settings. In each case the storage location of the `SKILL.md` folder decides which sessions pick it up.